**"Claude Code: Show Message Timestamps" in VS Code**

"Claude Code: Show Message Timestamps" is a VS Code setting added in Claude Code 2.1.284, and it is off by default. When turned on, it shows a time above each prompt and response, with a date line where the day changes. The release also changed `CLAUDE_CONFIG_DIR` in the `claudeCode.environmentVariables` setting so that it applies only when it is an absolute path, and passed it to terminals that continue the chat.